**Building a failure dashboard for Claude Managed Agents traffic**

A dashboard is only as useful as its grouping key. For Claude Managed Agents (in beta under `managed-agents-2026-04-01`), two stable keys come with every failed call: the HTTP status and the inner `error.type`. The body follows the standard Anthropic API error format, where the outer `type` holds the word `"error"` and so cannot separate one failure from another. This Python function takes the status and the parsed JSON body:

```python
def metric_labels(status: int, body: dict) -> dict:
    return {
        "status": status,
        "kind": body["error"]["type"],   # e.g. "invalid_request_error"
        "is_conflict": status == 409,
    }
```

Leave `error.message` out of the labels. It describes the failure for a person, which suits a log line. The conflict flag shows why the status is preferred: the wording of a conflict message can change, while 409 is the signal to test.

Suggested panels:

- **Conflicts (409, `conflict_error`).** The request clashed with the resource's present state. Updating an agent with a stale `version` is one way to land here.
- **Throttling (429, `rate_limit_error`).** Too many requests were sent. The rate limit headers on the response give the retry timing, so confirm that clients read them.
- **Missing resources (404, `not_found_error`).** A caller asked for something that does not exist.
- **Bad payloads (400, `invalid_request_error`).** The request was malformed or a required parameter was absent.
- **Oversized bodies (413, `request_too_large`).** The body went past the maximum allowed size.

Keep the last three panels apart. A wrong identifier, a broken payload and an oversized body are separate bugs, and a merged count would hide which one grew.